The `system` role can appear inside `messages[]` on supporting Claude API models, and no beta header is needed for it. An entry of this shape delivers fresh operator instructions in the middle of a conversation:

```
{"role": "system", ...}
```

The agent's system prompt is left as it was, so the cached prefix of the prompt stays intact. Support is limited to certain models. For a model without it, the substitute is a `<system-reminder>` text block placed in the user turn.